**Troubleshooting: a check fails during a no-gap MCP tunnel change on Docker Compose**

*Applies to:* a Claude Enterprise MCP tunnel on a single Docker Compose host, where a second Compose project (its name is in the shell variable `NEW`) has been started beside the first to avoid a service gap.

*Symptom 1.* The new proxy's log lacks `mcp-proxy listening`.

*Symptom 2.* The new tunnel client was started with this command:

```bash
docker compose -p "${NEW:?}" up -d && sleep 5 && docker compose -p "$NEW" logs tunnel-client
```

Its log is missing `relay authenticated`, or it includes an `at capacity` line. Either result means the step has not passed.

*Symptom 3.* A tool call from Claude fails during testing. The test consists of repeating tool calls until the following log shows `request completed` with status `200` or `202`, and a single failed call stops the procedure:

```bash
docker compose -p "${NEW:?}" logs mcp-proxy
```

*Fix.* The response is the same for all three. Do not continue to the step that stops the first project. Remove the new project before retrying:

```bash
docker compose -p "${NEW:?}" down
```

Then revert or repair the edit right away. Both projects run from one directory, and the first project loads those same files the next time it restarts. Removing the new project leaves the faulty edit on disk, where a restart of the first project would pick it up.